Ninety days, or 7,776,000 seconds, is the longest expiry that can be set on an upload to the Claude Files API, and 3,600 seconds (1 hour) is the shortest. The clock starts at the upload, the number must be whole, and the choice is final because the expiry can't be edited afterward. Java developers set it with `expiresInSeconds` when building `FileUploadParams` in the Anthropic Java SDK. Setting it does not guarantee deletion; Anthropic's Files documentation has a File expiration section to check before using expiry for data handling.

```java
client.files().upload(
    FileUploadParams.builder()
        .file(Paths.get("/path/to/doc.pdf"))
        .expiresInSeconds(3600L)
        .build());
```